A technical writer named Hana shares a Claude Code slash command that searches documentation. One user wants more results, another wants plain output without color, and Hana doesn't want either of them editing the command itself.

The marketplace guide of the plugin-dev plugin's command-development skill shows a pattern for user preferences. The command first declares its default settings; the template uses `verbose: false`, `color: true` and `max_results: 10`. It then looks for a user config file at `.claude/plugin-name.local.md`, whose YAML frontmatter (the settings block at the top of a Markdown file) holds the user's values. When the file exists, the command reads those settings. When it is missing, the command falls back to the defaults and says how to customize:

```bash
echo "Using default configuration"
echo "Create .claude/plugin-name.local.md to customize"
```

Hana's users keep their choices in that file, and newcomers can run the command without creating it.